`@anthropic-ai/bedrock-sdk` is the npm package of the Anthropic SDK for AWS Bedrock, a library for TypeScript and JavaScript projects. It provides convenient access to the Claude API via AWS Bedrock, so requests to Claude go through that AWS service rather than directly to api.anthropic.com. One command adds the package to a project:

```sh
npm install @anthropic-ai/bedrock-sdk
```